**What a spending cap counts**

Luis runs a nightly agent that picks up yesterday's data-cleaning work where it stopped. He wants a spending ceiling for tonight's run, but he worries that yesterday's spend will use it up before any work starts.

The Claude Agent SDK's budget option is `maxBudgetUsd` in TypeScript and `max_budget_usd` in Python. It counts only the `query()` call's own spend. When a call resumes a session through the `resume` option, the earlier totals are restored and appear in the result's `total_cost_usd`, but they don't count against the budget. Tonight's reported total can therefore include spend that the cap ignores.

One more rule matters if Luis uses streaming input mode, where one call carries many turns: a `/clear` starts the budget over. A call that clears its conversation gets a fresh budget after each `/clear`.